**Q: Can I validate an MCP tunnel server cert entirely offline, without bothering a Claude Enterprise Owner?**

Usually not. The OpenSSL check compares only local files, so it can't show whether the tunnel has your certificate authority (CA) active. Start by printing the CA's SHA-256 fingerprint from the directory that holds `ca.crt`:

```bash
openssl x509 -in ca.crt -noout -fingerprint -sha256 | cut -d= -f2 | tr -d : | tr A-F a-f
```

Ask an Owner to find that value under **Certificates** on the tunnel's page. The single exception is a CA that you added earlier in the same task; then you may skip this step.

When the CA isn't active, the remedy depends on why. One that was never added needs adding. One that was revoked or has expired needs replacing.